A university library is writing catalog descriptions for a backlog of digitized letters. The developer's script sends them one at a time and waits for each answer, although nobody reads the results until the following week. The whole job is estimated at 50 million input tokens and 5 million output tokens.

On Claude Fable 5.2 (`claude-fable-5-2`), input costs $8 per million tokens and output costs $40 per million tokens. At those base prices the backlog comes to $400 for input plus $200 for output, or $600. Requests submitted through the Batch API get a 50% discount on both input and output, which works out to $4 and $20 per million tokens. Sending the letters as Batch API requests brings the same job to $300.